**Pairing session transcript: a paging loop that depends on one beta version**

*Noor:* This job lists the files of one Managed Agents session through the Claude Files API. It narrows the list with `scope_id`, and it still pages with `after_id`. I thought `after_id` returned a 400 once you stopped sending `files-api-2025-04-14`.

*Teo:* With no beta header at all, it does. Look at what the job sends, though:

```http
GET /v1/files
anthropic-beta: managed-agents-2026-04-01
```

`scope_id` works under a Managed Agents beta header, which is why our SDK code calls it through the beta Files namespace and passes that beta. This particular version, sent without `files-api-2025-04-14`, has a compatibility allowance on `GET /v1/files`: `before_id` and `after_id` are still accepted.

*Noor:* Could I add `page` and keep `after_id` as a fallback in the same request?

*Teo:* No. The older cursors can't be combined with `page`, or with `ids[]`. Each request uses one style.

*Noor:* The response has more fields than I expected.

*Teo:* Under `managed-agents-2026-04-01` the list carries `next_page` together with `has_more`, `first_id` and `last_id`. Apart from that, you get the stable shapes.

*Noor:* What happens when we move to a newer Managed Agents beta?

*Teo:* Later versions receive the plain shape, `{ data, next_page }`. The three extra fields go away and so does the allowance for `before_id` and `after_id`, so this loop would stop working.

*Noor:* Then I'll rewrite it today. It will read `next_page` from each response and send that value back as the `page` query parameter. That works under the current header and under the plain shape.